**Compatibility reference: Claude Platform features when Anthropic Human Review is off**

Several features change behavior once a workspace has Anthropic Human Review turned off. Anthropic Human Review is the arrangement under which approved Anthropic reviewers can look at the findings of automated safety monitoring. In the table, EFS is Enterprise Frontier Safeguards (your own storage and your own review), and ZDR is Zero Data Retention.

| Feature | Status with review off | Detail |
| --- | --- | --- |
| Batch API | Available, with one exception | It is unavailable if the organization has a Legacy ZDR arrangement, and that exception reaches workspaces that have since moved to EFS. |
| App Attest | Unavailable | It doesn't work in such a workspace. |
| Claude Managed Agents dreams | Unavailable | They run in no workspace with review off. |
| Claude Managed Agents sessions | Conditional | Turning review off can stop new sessions and existing ones. |

**If the Batch API exception applies.** Two alternatives exist. Send the requests through the Messages API, or submit the batches from a workspace in which Anthropic Human Review is on.

**Where batches are kept.** The review setting has no effect on batch storage: Anthropic stores batches in either state. This holds for EFS workspaces too, and in those workspaces your team has no ability to review batch requests.

**Reading the table.** The Batch API row depends on a property of the organization (its Legacy ZDR arrangement), so the workspace's current setup alone doesn't settle the question. The App Attest and dreams rows carry no exceptions.